**Q: I've used Common Room for a while. I figured the segment Claude saves after an ROI analysis is built on a filter that reproduces the attribution logic. Is that how roi-attribution does it?**

It isn't. In Common Room's partner-built plugin, the roi-attribution skill has Claude call `commonroom_create_segment` with entityType organization and no filter. The organizations are added explicitly afterwards, through `commonroom_update_object`.

The context of the analysis goes into the segment's name, which is based on three things. The definition is what you agreed with Claude before computing, such as stages, opportunity types, amount, match rule and timing. The slice is the portion of rep activity analyzed, for instance one rep or one segment. The window is the period the analysis covered.